Claude Opus 5.6 has its own rule within Enterprise Frontier Safeguards (EFS) on Amazon Bedrock, a beta that otherwise goes live only after an organization connects its own Amazon S3 bucket. For this model the bucket isn't needed if AWS confirms that zero data retention is on. The confirmation has to come from AWS. It shouldn't be taken to cover other models, and AWS should be asked before any of them is used without a bucket.